**`toolSpec` in Claude on Amazon Bedrock**

`toolSpec` is the structure that holds a tool's final schema for Claude on Amazon Bedrock. It contains three entries: `name`, `description` and `inputSchema`. The `name` and `description` help Claude understand when to use the tool, while `inputSchema` holds the detailed argument specifications. The Python outline below shows the layout for a weather tool, with the description text and the argument specifications elided.

```python
{
    "toolSpec": {
        "name": "get_weather",
        "description": "...",
        "inputSchema": ...,
    }
}
```